**Q: Has Anthropic written up how its own marketers use Claude Code? I heard about a big speedup in making ads.**

Yes. On January 26, 2026, Anthropic published an article titled "How Anthropic's Growth Marketing team cut ad creation time from 30 minutes to 30 seconds with Claude Code." It profiles Austin Lau, a growth marketer at Anthropic, who went from never having opened a terminal to building Figma plugins and automated ad generation workflows. He did this without writing a single line of code himself, by describing his problems to Claude Code. The piece appears on claude.com under the Claude Enterprise product label.